# Decision Guide: Are the Instructions in a CLAUDE.md File Executable?

The claude-md-improver skill, from the CLAUDE.md Management plugin in `anthropics/claude-plugins-official`, scores CLAUDE.md files on a criterion called Actionability, worth up to 15 points. It asks whether the instructions can be carried out as written.

## Choosing the level

- If commands can be copy-pasted, steps are concrete and paths are real, the instructions count as executable and the score is 15.
- If the content is mostly actionable, the score is 10.
- If some instructions are vague, the score is 5.
- If the content is vague or theoretical, the score is 0.

## Gathering evidence first

Before any criterion is scored, the skill's assessment process has the reviewer cross-reference the file with the codebase. The reviewer runs the documented commands, mentally or actually, confirms that the referenced files exist, and verifies what the file says about the architecture.

## Recognizing red flags

The skill's quality criteria list seven red flags, grouped here by theme. Three show a mismatch with the project: commands that would fail because of wrong paths or missing dependencies, references to deleted files or folders, and outdated tech versions. Two show content that was never tailored: template text copied and pasted without customization, and generic advice that is not specific to the project. The last two concern upkeep: "TODO" items that were never completed, and information duplicated across multiple CLAUDE.md files.